**Q: I've always put `core.sshCommand` in `~/.gitconfig`, but git in my Claude Code self-hosted runner hooks ignores it. What's the right way now?**

Since v2.1.280, git in the runner's lifecycle hooks (`checkout` and `post-session`) ignores both `core.sshCommand` and `core.askPass` from configuration files. Set `GIT_SSH_COMMAND` in the runner's environment for a custom SSH command, or `GIT_ASKPASS` for a credential prompt program.

One warning matters here: sessions inherit the runner's environment, so both variables also reach the git that the session itself runs. Don't put a credential in either one. This applies to Claude Code self-hosted environments, which are in public beta on Team and Enterprise plans.